**If agents push code around the clock at Anthropic, CI load must be smooth now, right?**

No. Sachin Malhotra, writing on September 14, 2026 about scaling test impact analysis at Anthropic, described a higher baseline that still had bursts. The floor of continuous integration (CI) activity rose because agents push code overnight and on weekends. Activity nonetheless remained bursty, and he attributed that to people: human engineers still drove and approved a significant amount of pull requests. By his report, then, agents lifted the minimum level of CI work at Anthropic without evening out the load.